**Question:** We're stuck on an auth component with no ES256 support whatsoever, so it can't validate Sign in with Claude ID tokens. Are we out of luck?

**Answer:** No. Anthropic can sign your app's ID tokens with RS256 instead, and that switch exists for libraries or services that can't verify ES256. Someone with the Admin role in your Claude Console organization has to make it:

1. Open the app from the OAuth apps page, https://platform.claude.com/customers/oauth-apps.
2. Go to the **Settings** tab and set **ID token signing algorithm** to **RS256**.
3. Click **Save changes**.

Allow up to 2 minutes for it to take effect; tokens might use either algorithm until then. The feature is a Beta Service, so its behavior can change.